The Autonomous Coding Agent Demo is a project in the `autonomous-coding` folder of Anthropic's claude-quickstarts repository on GitHub. It is a minimal harness that demonstrates long-running autonomous coding with the Claude Agent SDK. The harness implements a two-agent pattern, pairing an initializer agent with a coding agent, and this pair can build complete applications over multiple sessions.